A general contractor wants to see which supplier bills are late. An earlier summary showed a negative overdue total, which made no sense to him.

That figure matches a defect described by the report-builder skill in Anthropic's small-business plugin. AP aging groups accounts payable, the bills a business owes, into buckets by how overdue they are. The QuickBooks AP aging summary tool nets vendor credits into those buckets and reports negative overdue totals, so the skill says never to use it.

Claude is told to call the AP aging detail tool, `qbo_accounting_get_ap_aging_detail`, instead. The call is constrained by `vendor_name` or by `due_before`, and Claude then sorts the returned rows into buckets itself. For the contractor, that could mean narrowing the call to one lumber supplier by name, or to bills due before a chosen date.